**Checking a Claude dream with a gcloud access token**

An access token printed by `gcloud auth application-default print-access-token` can authorize a request for a dream, the asynchronous job in Claude's research-preview Dreams API that writes a reorganized memory store. The project and workspace are named in the URL path:

```bash
curl https://claude.googleapis.com/v1/projects/$ANTHROPIC_GOOGLE_CLOUD_PROJECT/locations/global/workspaces/$ANTHROPIC_GOOGLE_CLOUD_WORKSPACE_ID/invoke/v1/dreams/$DREAM_ID \
    -H "Authorization: Bearer $(gcloud auth application-default print-access-token)" \
    -H 'anthropic-version: 2026-10-21' \
    -H 'anthropic-beta: dreaming-2026-04-21'
```

Sent this way, the command calls the Get a Dream endpoint on Google Cloud (Anthropic managed).